When a client adding a value to a project tag key through the Claude Admin API cannot tell whether its write went through, it can safely send the same request again. This uncertainty arises when Add Project Tag Value, a beta endpoint for eligible Claude Enterprise organizations, answers with status `503`, since a write that returns this status may already have applied. A value that is already on the key's list simply comes back unchanged.